On call overnight, Nadia sees the gateway for her team's Claude Code sessions contacting Anthropic, and she can't tie the calls to any request from a session. She wants to know whether the gateway has reasons of its own to call out.

It does. The self-hosted Agent Proxy makes its own calls to Anthropic for three purposes:

- obtaining tokens with its key, the Agent Proxy key that identifies the proxy to Anthropic
- sending heartbeats
- getting the certificate authority (CA) certificate for the GitHub relay

Claude Code's download of the proxy travels on the same path to Anthropic.

These calls are listed apart from the checks that describe a session's requests and from a session's API calls. Nadia adds them to the on-call notes as known traffic between the proxy and Anthropic.